Helen, a Primary Owner, wants Claude to see her company's list of document tags so she can pick some to restrict. She hesitates, wondering whether signing in exposes her mailbox.

Sensitivity label blocking, in beta for Enterprise plans, uses this sign-in to check her role and read the list of Microsoft Purview labels. Claude doesn't read files or email with it. To connect the Microsoft Entra tenant:

1. In a web browser, go to Organization settings > Data and privacy.
2. Open "Blocked sensitivity labels."
3. Click "Connect tenant."
4. Sign in with a Microsoft account that has a required Entra role, such as Global Administrator or Security Administrator.
5. Check the name and tenant ID, then click "Connect tenant" to confirm.

She should finish the last step soon, because the Microsoft sign-in expires after a short time.